Keep your Azure setup exactly as it is once access has been confirmed, even when no link appears. A business whose customers use Claude through its product should make no further linking attempt and should go to its account team. Anyone else acts on whichever message is shown. These rules cover the case in which the Verification Portal for Claude Platform verifies an Azure subscription but doesn't link it.